Opus and Sonnet support for streaming thinking summaries, the Claude API feature that streams a summary of Claude's thinking when `display` is `"summarized"`, covers eleven model IDs. The seven Opus models are `claude-opus-5-6`, `claude-opus-5-5`, `claude-opus-5`, `claude-opus-4-8`, `claude-opus-4-7`, `claude-opus-4-6` and `claude-opus-4-5-20251101`. The four Sonnet models are `claude-sonnet-5-6`, `claude-sonnet-5-5`, `claude-sonnet-5` and `claude-sonnet-4-6`.